Before her group adopts a new tool, a principal investigator asks what makes its analyses able to withstand a reviewer's scrutiny. For Claude Science, Anthropic names five design choices that it says make the app suitable for scientific work.

1. **Persistent kernels.** A dataset is loaded once into a Python or R kernel and stays in memory.
2. **Full provenance on every artifact.** Figures, tables, reports and notebooks each carry four layers of history.
3. **A background reviewer.** A separate agent flags claims it cannot trace to evidence.
4. **Plans before actions, with visible permissions.** Each task is drafted as a plan that waits for approval, and access decisions can be reviewed or revoked.
5. **Built-in biosecurity safeguards.** These address biology's dual-use nature.

She can use the five items as an agenda for her group's evaluation.